**Save first, investigate second**

Put message retrieval at the very start of your Safety Case workflow, ahead of any analysis. Flagged messages in the beta Safety Cases API expire 28 days after their creation at the latest, an open case adds nothing to that period, and a message can become unreadable before its stated expiry. The period is measured from the message's own `created_at`. Each read reports the expiry in the field `content_expires_at`.